Claude Code's redesigned projects, in beta as of September 17, 2026, can be steered from a phone. They also do not depend on the user staying present: the work keeps going after the user steps away. In these projects Claude manages the work that the user has described, including running parallel threads.